`No project document found with the provided id.` is a 404 `not_found_error` message in the Claude Compliance API. The document content and metadata endpoints return it when a project document ID does not exist or has been deleted. It applies to text project documents (`claude_proj_doc_...`), not to project files. `DELETE /v1/compliance/apps/projects/documents/{document_id}` uses a longer message:

```text
No project document found with the provided id, or it has already been deleted.
```